Viktor has been handed four credentials by his Zoom account administrator, and two of them have "Key" in the name. He is wiring up a support feature for a hotel booking site and isn't sure which key goes into the script address and the login token.

For the Zoom Cobrowse SDK, both places take the SDK Key. It is used in the CDN URL that loads the SDK and in the `app_key` claim of the JSON Web Token (JWT) that authenticates customers and agents. The API Key serves a different purpose: optional REST API calls.

```javascript
loadJs(`https://us01-zcb.zoom.us/static/resource/sdk/${ZOOM_SDK_KEY}/js/2.13.2`);
```

```json
"app_key": "YOUR_SDK_KEY"
```

The SDK Key is public, while the API Key is private. If the SDK doesn't load, Viktor should verify that the SDK Key in the CDN URL is correct.